**Client secret: mandatory for a Claude custom connector, or can customers leave it blank?**

Customers can leave it blank unless your server insists on one. In the dialog where someone adds a remote MCP server to Claude as a custom connector, the OAuth client secret is an optional field. A customer needs a secret only when your authorization server requires confidential-client authentication, meaning the client has to prove its identity as well as state its client ID. As the server's developer, demand a client secret from confidential clients only. For context, Dynamic Client Registration registers Claude as a public client, and a Client ID Metadata Document normally does the same.